**Searching the reply text for "I can't help" feels fragile**

*A hobbyist using the Anthropic Python SDK:* Right now I scan Claude's wording for apologies to guess whether it turned a request down. Surely there's something cleaner?

*Answer:* Use the `stop_reason` field on the response. When a Claude model declines a request, the Claude API returns `stop_reason: "refusal"`, so one comparison replaces your text matching:

```python
client = anthropic.Anthropic()

response = client.messages.create(
    model="claude-haiku-5-5",
    max_tokens=1024,
    messages=[{"role": "user", "content": "How do I prevent buffer overflows in C?"}],
)
declined = response.stop_reason == "refusal"
```

If `declined` is true, the request often still has a path to an answer, because another model can usually handle it. "Usually" is the operative word: a second model may decline too.